# Design note: two version boundaries in how Claude Code handles unexpected paths

Claude Code touches paths that a user controls, and two of its reactions to a bad path depend on the version. Knowing the boundaries, v2.1.214 and v2.1.219, helps match a symptom to its cause.

## v2.1.214: a directory where a shell file is expected

To detect an outdated `claude` alias, `claude update` and `claude doctor` examine `~/.bashrc`, `~/.config/fish/config.fish` and `~/.zshrc` (or `$ZDOTDIR/.zshrc` for users who set `ZDOTDIR`). On macOS they also examine one more file, the first existing one among `~/.bash_profile`, `~/.bash_login` and `~/.profile`.

In releases earlier than v2.1.214, finding a directory at any such path stalled both commands. `claude update` stopped just after `Checking for updates`, `claude doctor` stopped silently, and `/status` showed an empty System diagnostics section. A user on such a release can move the directory out of the way or upgrade to v2.1.214 or later. The upgrade has to go through the install script, because `claude update` is one of the commands that hangs.

## v2.1.219: validation of the Git Bash path

On Windows, `CLAUDE_CODE_GIT_BASH_PATH` points Claude Code at a particular Git Bash executable.

| Value | Before v2.1.219 | v2.1.219 and later |
| :- | :- | :- |
| Existing file named `bash.exe`, `sh.exe`, `bash` or `sh` | Used as the shell | Accepted |
| Existing file with another name, such as `git-bash.exe` | Used as the shell, name unchecked | Ignored |
| Nonexistent path | Exit at startup with `Claude Code was unable to find CLAUDE_CODE_GIT_BASH_PATH path` | Ignored |

When the variable is ignored, Claude Code auto-detects Git Bash as if it were unset and logs a warning that `--debug` reveals.